**Input sanitization and output filtering compared**

Two controls in Anthropic's "Zero Trust for AI agents" guide sit on opposite sides of an AI agent. The techniques of input sanitization also apply to output filtering, but the guide gives the two different objectives.

| | Input sanitization | Output filtering |
|---|---|---|
| Point of action | Before the agent processes content | On what the agent produces |
| Objective | Protecting agents from malicious actors | Typically, preventing data loss |
| Reason it is needed | Agents cannot reliably distinguish legitimate instructions from malicious payloads embedded in user input | Even well-secured agents can be manipulated into generating harmful outputs |

On the inbound side, validation serves as an external filter that rejects suspicious content before it reaches the agent.

On the outbound side, filtering prevents agents from leaking sensitive data or producing harmful content. The guide names three things a manipulated output can potentially do: expose credentials, reveal confidential information, or enable social engineering attacks. Defenders hold an advantage at this stage. An organization knows the data it owns and processes, which puts it in the best position to develop patterns that match that data.

One technique covers both directions. According to the guide, organizations that are developing their own models can apply mitigation techniques such as constitutional classifiers during training. The result is a set of specifically trained LLM guards that monitor both input and output.